In the Claude for Manufacturing plugin, the `data-consolidate` skill sets a rule for mismatched units while it joins plant data: when units differ between sources, Claude is to flag the difference and not sum the values. The skill also covers one specific time-unit case. If a routing (the operations listed for a part) is in minutes and the operation actuals are in hours, both rows get flagged and nothing is converted in the dataset.